Old tool results are already being pruned from a grant-writing assistant's transcript, but it remains heavy. The cause turns out to be the calls themselves: each time Claude saves a draft, the whole proposal text sits in the parameters of its `tool_use` block, the block in which Claude requests a tool.

The `clear_tool_uses_20250919` strategy of context editing on the Claude API clears old tool results. Its optional setting `clear_tool_inputs: true` extends the clearing to the `tool_use` parameters too:

```json
{
  "context_management": {
    "edits": [
      {"type": "clear_tool_uses_20250919", "clear_tool_inputs": true}
    ]
  }
}
```

Context editing is in beta, so use `client.beta.messages.*` with beta `context-management-2025-06-27`. The removed drafts are not summarized. On Claude Opus 5.6 and Claude Sonnet 5.6, tool results are cleared without warning, so check that the model saves what it needs to memory in time or list the tool in `exclude_tools`.